**The `Cross-matter context:` flag when off**

`Cross-matter context:` is a flag in the practice-level CLAUDE.md, the practice profile of the ip-legal plugin in Anthropic's claude-for-legal repository. Its default is `off`. According to the plugin's matter-workspace skill, when the flag is off, a skill working in matter A never reads files in `matters/B/` for any other `B`, where each matter is a separate client or engagement folder. The skill calls this "the confidentiality guarantee the setting exists to provide."